**Questions and answers about LMTY Skills**

*What is LMTY Skills?*
It is a plugin that offers AI skills for company and market research, and it is listed in the Claude marketplace.

*Under what name does the marketplace carry it?*
The displayed title is LMTY Skills. In the marketplace address, the plugin is identified as `competitive-skills-by-lmty`, so both names refer to the same plugin.

*Is the plugin open source?*
Yes. The Claude marketplace listing for LMTY Skills states that it is open source.

*What does connecting LMTY give a user?*
The listing puts it in one sentence: "Connect LMTY for public company profiles, your tracked competitors, and market history." By that account, a connection brings three kinds of information.

*How do those three kinds of information differ?*
Public company profiles describe companies. Tracked competitors are specific to the user, as the word "your" in the listing shows: they are the competitors that the user tracks. Market history concerns the past of a market.

*Are LMTY Skills and LMTY the same thing?*
The listing uses the two names for different purposes. LMTY Skills is the open-source research plugin in the Claude marketplace, and LMTY is what a user connects in order to get the profiles, the tracked competitors and the market history.